**Release channel is grayed out in Claude for Windows. I can see it but can't click it. Why?**

A grayed-out Release channel setting means that Claude for Windows was installed with an older installer. The release channel is the choice between Stable and Latest that sets which version Claude Desktop gets when it updates. To change it in your situation, you need to reinstall Claude Desktop from the Claude downloads page.

Reinstalling can put data stored on your computer at risk, so save anything you need first. This case differs from a computer where IT has set a Claude policy, because there the setting doesn't appear at all.